Anyone reproducing Anthropic's context lifecycle test on Claude Sonnet 5 needs two sets of thresholds, one per triage job. For the long job, a prompt above 50,000 tokens set off a clearing of 40,000 tokens or more; for the 20-issue job, a prompt above 20,000 set off a clearing of 2,000 or more. The three latest tool uses were kept. Those numbers configure context editing. The remaining pair, 80,000 input tokens on the long job and 50,000 on the 20-issue job, marks where compaction began.